One image-resizing routine serves two audiences at a vintage clothing marketplace: a backend on the Claude API and staff working in Claude Code. Its first step installs a helper library system-wide, and the developer asks whether that step suits both.

It suits neither. The routine is an Agent Skill, and package rules for Skills differ by surface. The Claude API permits no runtime package installation, so only pre-installed packages work; the code execution tool documentation lists them. Claude Code discourages global installation: Skills should install packages only locally, to avoid interfering with the user's computer. The developer removes the install step from the API version and rewrites the script around a pre-installed package. The Claude Code version switches to a local install. Maintaining both is expected anyway, as Claude Code Skills are filesystem-based and separate from Skills uploaded through the API.